**Does the status of the account that generated a thinking block matter to the Claude API at all?**

It can. Under preserved thinking, the feature that determines whether models such as Claude Opus 5.5 or Claude Fable 5.2 can use thinking blocks sent back from earlier turns, the API can drop blocks that come from an account that isn't in good standing. This is an additional reason for a drop, alongside a model that can't read the blocks and the rule that ties some models' blocks to their producing account or a linked one. To see which thinking blocks the API dropped or let through on a given request, read `input_transformations` in the response.